An elevator maintenance company's tools developer is deciding whether one read-only Slack utility can cover her week. Claude acts oddly in the field technicians' channel, a manager wants every place where access to the parts-ordering system has been attached, and the director wants a summary of Claude's setup in all channels.

Each request is a standard reason to audit Claude Tag settings with the Claude Tag API, a beta open only to Claude Enterprise organizations. For the odd channel, read it with `include_inherited` set to `true` and check where each value originates. For the sensitive system, list the targets of the Bundle (a named set of access such as connectors and repositories) that grants it; targets don't show all of Claude's access. For the summary, list every workspace and channel, read all pages, and check claude.ai for what the lists leave out.